**Letting Claude pause until slow work finishes**

While a slow custom tool runs asynchronously in the Claude API, Claude may have nothing else to do. With no means of pausing, it could only check on the job again and again or end its turn with nothing to say. A dedicated entry in `tools` gives it that means on models that support async tools. The entry carries a cap in seconds that Claude is told about, though only your own code enforces the cap. This is the wait tool, of type `wait_20261101`:

```json
{ "type": "wait_20261101", "name": "wait", "max_wait_seconds": 600 }
```